A frontend developer uses the Claude Code extension for VS Code and writes his own guidance on how Claude should test pages in the browser. He noticed that the extension also added its stock browser instructions to his session's messages. He wants those gone, but he still needs Claude to drive the browser.

The environment variable `CLAUDE_CODE_DISABLE_CFC_PROMPT` covers this. In version 2.1.314 (October 30, 2026), the VS Code extension changed so that the variable also stops it from adding the Claude in Chrome instructions to a session's messages. The browser tools stay available, so setting it does not take away Claude's ability to use them.

He makes sure that he is on 2.1.314 or later and sets `CLAUDE_CODE_DISABLE_CFC_PROMPT` for the environment the extension runs in. On earlier versions, the variable did not stop the extension from adding those instructions.